A freelance developer has been asked to put live video meetings inside a client's iPhone app and wants to know whether any reference covers the whole job on Apple's platform. The partner-built Zoom plugin for Claude, kept in the GitHub repository anthropics/knowledge-work-plugins, contains one: the Meeting SDK iOS Guide, at `partner-built/zoom-plugin/skills/meeting-sdk/ios/ios.md`.

Its stated scope is iOS Meeting SDK integration in four areas. The first is initialization and authentication. The second is the user interface, both the default UI and a custom UI. The third is getting into a meeting, either by joining one or by starting one. The fourth is in-meeting features. Together these run from bringing the SDK up inside the app to what happens once a call is underway, so the developer can match each part of the client's request to one of the four areas.